**Can one Claude Code theme file change the accent color, the diff colors and my message background together, or do I need several files?**

One file is enough. A Claude Code custom theme is a JSON file in `~/.claude/themes/`, and its `overrides` object maps color tokens (named interface colors) to values from any mix of groups. Save this as `~/.claude/themes/midnight.json`:

```json
{
  "name": "Midnight",
  "base": "dark",
  "overrides": {
    "claude": "#a78bfa",
    "planMode": "#38bdf8",
    "diffAdded": "#14532d",
    "diffRemoved": "#7f1d1d",
    "userMessageBackground": "#1e1b4b"
  }
}
```

This recolors the brand accent (`claude`), the plan mode border (`planMode`), the backgrounds of added and removed diff lines, and the background behind your messages. Tokens you leave out keep the `dark` preset's values. Choose Midnight in `/theme`; if this is your first theme file and it isn't listed, restart Claude Code once.